Knowing that a feature qualifies for zero data retention (ZDR) doesn't settle how a Claude Platform request is retained. The model may have data retention requirements of its own, and those keep applying. The request may also go through message threads or Message Batches, both of which are outside ZDR. These limits hold for Resumable Messages, the ZDR-eligible beta (header `resumption-2026-10-08`) with which a single assistant turn on a supported model runs across multiple Messages API requests.